After each round of tuning a Claude-powered news digest, a developer has been computing averages and saving them in a summary file beside the results. What he lacks is a short note of what each version changed.

In the `/claude-api hillclimb` workflow for iterating against a fixed eval, `summary.json` serves that second purpose. It is a per-variant header for the report, stored in directories like `baseline/` and `v1/`. Aggregate stats don't belong in it, because the report recomputes them from `results.jsonl`, the file of per-case results.

```json
{ "description": "Enable web_search tool",
  "target": "system_prompt",
  "suspicious": "val lift not replicated on a second seed" }
```

All fields are optional. `description` says what the variant does, and `suspicious` in this example flags a gain that failed to repeat. `target` takes one of four values: `"system_prompt"`, `"skill"`, `"tools"` or `"code"`.